# Questions from a P1 contact about Claude Tag

These answers are for the person a support team pages for a P1, its urgent severity level, in an escalations channel where Claude Tag (Claude added to the channel as @Claude) handles triage.

**Will Claude mention me on every escalation?**
No. Claude Tag can assess and route each message as it arrives and reserve @-mentions of a person for P1s. The purpose is to cut the time the team spends watching the channel for the one urgent escalation.

**What makes Claude hold back on lower severities?**
The triage instruction does. Claude mentions a person only where its instructions call for it, so the message that sets up triage should say plainly that a P1 is the only case that mentions someone.

**How does Claude know that I am the contact, or what our levels mean?**
The channel's history may already show the team's severity levels, its owners and its P1 contact. If it does not, those three things belong in the triage instruction.

**Can I narrow my alerts further?**
Yes. Reply under any post from Claude and ask to be mentioned only when a decision is needed, for example:

> Mention me only when there is a decision to make.

**If I am rarely mentioned, how do I catch up?**
Ask Claude for the queue whenever you like. It can summarize the channel's posts for any period you choose and list the escalations that still need a person. A request might read:

> @Claude, summarize what was posted here since Monday and tell me which escalations still need someone.